# Review Notes: A Product Owner Reads an intent.md

In Anthropic's AI-native SDLC playbook (Claude Academy), the product owner reviews and corrects each agent-written `intent.md`, the Markdown proto-spec that starts development, before it is committed. These notes cover the playbook's example file, shown here with the section bodies omitted except for the last.

```markdown
# Intent: claims status self-service
Author: J. Ortiz (claims operations). Status: draft.
## Problem
## Proposed outcome
## Affected users and systems
## Constraints
## Open questions
Do third-party loss adjusters need access too?
```

**On structure.** The first line titles the intent and the second gives author and status. Five headings follow: Problem, Proposed outcome, Affected users and systems, Constraints, and Open questions. The question about loss adjusters is still unresolved, and the last heading gives it a place in the file.

**On origin.** This intent names an author in claims operations. An intent can begin with a person's idea, a filed ticket, or an incident surfaced through an alert, and it gets the same review and correction from the product owner in each case.

**On location.** If this change concerns a single product, the simplest place for the file is an `intent/` folder in the product repo, where the artifact chain sits beside the code derived from it. A monorepo uses a directory. A separate intent repo justifies its overhead only when intent spans many repositories.

**On the outcome.** Merging the artifact accepts it into Stage 2: Design, and a closed review rejects it. Each decision feeds the survival rate, the playbook's lagging indicator, which is the share of `intent.md` files accepted rather than closed. If this file is accepted, the team also counts any edits made to it after the first `spec.md` commit for the same change.